Whether a saved piece of model reasoning can be sent back to the Claude API depends, for Claude Haiku 5.5, on which account sends it. The originating account qualifies, and so does any account linked to it; no other account does. The content subject to this rule is the thinking block, the block of type `thinking` that can open a Claude Haiku 5.5 response even when the request never mentioned thinking.